Because tool search, programmatic tool calling, prompt caching and context editing act at different points in the pipeline, they are not interchangeable on Claude Platform. Each addresses a different source of context pressure. The selection rule is to look at where the agent's tokens are going and take the approach aimed at that source. For example, an agent whose tokens go mostly to tool definitions loaded upfront matches tool search, and one whose history is full of outdated `tool_result` blocks matches context editing.